# `defaultState` for remote `managedMcpServers` entries in Claude Desktop

`defaultState` arrived in Claude Desktop v4.29.0 (2026-10-27) as a field of remote entries in `managedMcpServers`, the managed configuration key for MCP (Model Context Protocol) servers. With the value `"off"`, the connector stays out of each person's sessions until they turn it on under Connectors in the + menu. The field sits inside the entry:

```json
"defaultState": "off"
```

Adding `"off"` to a connector that is already in use turns it off for everyone who has not switched it on.